**Tines and the automation trade-off**

Tines, a workflow automation platform for security and IT teams, combines no- and low-code simplicity with enterprise-grade power, security and flexibility, according to Anthropic's Tines case study. The case study says this combination eliminates a trade-off that traditional automation tools impose. With those tools, teams must pick either a powerful platform that requires engineering expertise or a simple tool that can't handle complex, multi-step security operations.